`provider_config` and `user_profile_id` are the two body fields in the examples for the Claude API's beta Create External Key endpoint. For an AWS KMS key, `provider_config` has `"type": "aws"` and the key's ARN in `kms_arn`. The `user_profile_id` binds the key to a user profile, which represents one of your customers. That binding cannot be changed later, and a bound key can only be attached to a Workspace with the same user profile. Omit the field only for your organization's own key.

```json
{
  "provider_config": {
    "kms_arn": "arn:aws:kms:us-east-1:111122223333:key/abcd1234-5678-90ab-cdef-000011112222",
    "type": "aws"
  },
  "user_profile_id": "uprof_01SDCCSbTxrXDpWc1phhtcfK"
}
```